The "how full is this chat" gauge in Amara's interactive-fiction app sometimes drops to almost nothing. Her code reads the final item in the usage breakdown that comes back from Claude and treats it as the size of the conversation.

The fault lies in taking whichever entry comes last. In the Claude beta Messages API, `usage.iterations` can end with a `compaction` entry, which reports the tokens of the server-side request that summarizes the context being closed. The context window size should not be derived from a `compaction` entry, even when it is the last one. The entry to use is the last one whose `type` is `message`, a model sampling iteration.

```python
entries = usage["iterations"] or []
# wrong: entries[-1] may be a compaction entry
last_message = next(
    (e for e in reversed(entries) if e["type"] == "message"), None
)
```